**Q: Before I add the Subframe plugin to Claude, I'd like to know which tools it has for making and changing designs. What are they called?**

The tools that the Subframe UI design plugin lists for designing, creating and editing fall into groups by name:

- Designing: `design_page`, `design_component` and `design_snippet`
- Creating: `create_project`, `create_page` and `create_component`
- Editing: `edit_page` and `edit_component`
- Copying: `duplicate`

Pages and components each appear in the design, create and edit groups. These nine aren't the plugin's whole toolset, since Subframe also lists tools for adding assets, such as `add_fonts`, and for deleting objects, such as `delete_page`.